**I'm reviewing a teammate's KMS policy for Claude CMEK. Does Anthropic get `kms:*` on our key?**

It doesn't. In the AWS KMS key policy for customer-managed encryption keys (CMEK), only your own account gets `kms:*`. The policy uses `"Version": "2012-10-17"` and holds three `Allow` statements, each with `"Resource": "*"`:

| Sid | Principal | Actions |
|---|---|---|
| `AccountRootAdmin` | `arn:aws:iam::<AWS_ACCOUNT_ID>:root` | `kms:*` |
| `AllowAnthropicCMEKCrypto` | Anthropic's role | `kms:Encrypt`, `kms:Decrypt` |
| `AllowAnthropicCMEKDescribe` | Anthropic's role | `kms:DescribeKey` |

Anthropic's role is `arn:aws:iam::915198916910:role/anthropic-cmek-client-us`. During your review, confirm that `AllowAnthropicCMEKCrypto` still has its `StringEquals` condition on `kms:EncryptionContext:anthropic:org_uuid`, set to your Anthropic organization UUID. Without that condition, verification of the key in Claude fails.